**File-based SPIFFE federation outside Python and Go**

A JWT-SVID is the signed token that SPIRE issues to identify a workload, and Workload Identity Federation exchanges it for a Claude API access token. With an Anthropic SDK in a language other than Python or Go, such as Java, the token can travel through a file. The workload obtains it from its runtime's SPIFFE Workload API client or from `spire-agent api fetch jwt`, saves it, and sets `ANTHROPIC_IDENTITY_TOKEN_FILE` to the file's path. The SDK rereads that file at every token exchange.

Isolating the token from the command's output depends on the SPIRE version. Where the `-output` flag exists, `-output json` produces a two-element array holding the SVID response and the bundle response:

```bash
spire-agent api fetch jwt \
  -audience https://api.anthropic.com \
  -socketPath /run/spire/sockets/agent.sock \
  -output json \
 | jq -r '.[0].svids[0].svid'
```

Versions without the flag print a labeled block. Piping that default output through `awk '/^[[:space:]]*eyJ/{print $1; exit}'` yields the token line.

Anthropic validates the token against a federation issuer, and the issuer has to be the right one. Signing keys and the OIDC Discovery Provider belong to a single SPIRE trust domain, so each domain is registered as its own issuer. The workload's federation rule is bound to the issuer that owns its SPIFFE ID.

A rejected exchange can surface as a `401` `authentication_error` reading `Authentication failed`, which reveals nothing about the cause. The deny reason is recorded in the Claude Console's authentication history, at `platform.claude.com/keys/workload-identity?tab=history`.